On the morning train, a nursing student wants to ask Claude a long question about drug calculation practice. Saying it quietly would be faster than typing, yet he hesitates, because he does not want his phone reading an answer aloud to the whole carriage. He also wants something he can scroll through while studying.

Dictation in Claude for iOS and Claude for Android does what he needs. It converts speech to text, so what he sends is an ordinary written prompt. After he taps the microphone icon beside the chat input field, speaks, and taps the arrow icon, the prompt appears in the chat window as text automatically. Claude's response comes back in text format too. Spoken replies belong to a separate feature, voice mode, in which Claude talks back.